`chat_cowork_unified_daily_active_user_count`, `chat_cowork_unified_weekly_active_user_count`, and `chat_cowork_unified_monthly_active_user_count` are the activity summary fields in which the Claude Enterprise Analytics API counts Chat and Cowork unified, the experience that adds Cowork's features to claude.ai chat. Other responses report the same product in an object: user activity and skill, connector, and plugin usage place it in `chat_cowork_unified_metrics`.